# The Organization Setup Wizard in Claude for Government

A new organization in Claude for Government is not ready for use the moment it exists. A tenant administrator creates the organization and names a primary owner, and at that point several items still have to be in place before the team can use Claude. The organization setup wizard is the tool for finishing that work. Its audience is organization owners, both those configuring a newly created organization and those coming back later to complete what they started.

The wizard does three jobs. It presents the remaining items in order, so the owner has a sequence to follow. It shows which items are already done. It also says when an item is waiting on someone other than the owner.

An owner reaches the wizard from the organization admin portal. For as long as setup is incomplete, the portal displays a banner with the text **A few steps remain before your team can use Claude**. The **Resume setup** control in that banner opens the wizard.

Inside, the wizard is divided into five steps:

1. **Welcome**
2. **Seat tiers**
3. **Seats & credits**
4. **Products**, which the step list marks **Optional**
5. **Finish**

Consider a person who has just been named primary owner of a new organization. She opens the organization admin portal, sees the banner, and clicks **Resume setup**. Moving from Welcome toward Finish, she learns which items are complete, which are still open, and which of the open ones depend on another party.